Not everyone who sets up Anthropic's product-legal plugin is an attorney, and the configuration written by its cold-start-interview skill records the difference. Three options exist: two for non-lawyers (with attorney access or without attorney access) and one for a lawyer or legal professional. When the user is a non-lawyer, the profile also asks for an attorney contact. Both entries, Role and Attorney contact, appear under "Who's using this" in the Product Counsel Practice Profile.